SKILL.md is the central file of a Claude Skill, which is organized as a directory containing SKILL.md and supporting files. The Skill's metadata sits in the YAML frontmatter of SKILL.md and consists of a name and a description. The name is limited to 64 characters and the description to 1024 characters. This frontmatter is the part of the Skill that Claude sees initially.